**The 540 KB stack limit and ignored Bun variables**

A stack limit of 540 KB or more became a requirement for running Claude Code on Linux and macOS with the release of December 7, 2026. On any platform, setting `BUN_INSPECT` stopped having an effect in that release, and so did most of the flags in `BUN_OPTIONS`. Both points accompanied one change in Claude Code 2.1.339: the move to ahead-of-time compiled binaries for all platforms.